# Review comments on a draft memo comparing Claude Fable models

A colleague drafted a model-selection memo using Anthropic's measurements on SWE-bench Pro, a public software engineering benchmark. Four sentences needed changes.

**Draft: "Claude Fable 5.1 scores 92.3%, so we can rank it on the public leaderboard."**

The figure is correct, but the ranking is not valid. Claude Fable 5.1 solved 92.3% at $1.19 USD per solved task in a single run at its default effort, counted over 478 problems. Those problems come from a 482-problem subset that Anthropic picked for compatibility with its evaluation harness, and scores on it are not comparable to the leaderboard.

**Draft: "We cross-checked against the Claude Opus 5.5 system card."**

Please remove this. The system card's SWE-bench Pro results used `max` effort and another problem set, so they measure something different.

**Draft: "Claude Fable 5.2 was tested under the same conditions as Claude Fable 5.1 and Claude Opus 5.5."**

Only the problem set matches. Claude Fable 5.2 has one run at `low` effort and one at `high`, covering 463 problems in grading containers with no network access. The figures placed beside it for the other two models were graded with network access. Label its costs as estimates too, because metering was applied to the token totals of each attempt instead of request by request.

**Draft: "The per-turn cap made no difference."**

State this per model. The cap was 16,384 tokens per turn. It stopped 8 of the 463 Claude Fable 5.2 attempts at `high`, and each counted as a failure, while no `low` attempt was affected. Claude Opus 5.5 lost 2 attempts to it at `xhigh` and none at its other settings. For Claude Sonnet 5.5 at `medium` and `high`, nothing was cut off.